**Q: I heard that Claude Code has new pricing keys for cache writes. Will my existing `modelPricing` and gateway overrides break?**

They won't, because the old keys still work. Claude Code 2.1.334 (December 1, 2026) added keys in two places, each with its own spelling style:

| Where | Keys added |
|---|---|
| `modelPricing` | `cacheWrite5m`, `cacheWrite1h` and, for Haiku 5.5, `longPrompt` |
| Gateway `pricing.overrides` | `cache_write_5m`, `cache_write_1h`, `long_prompt` |

Watch the casing when you edit. The `modelPricing` keys are camelCase, while the keys for the Claude apps gateway's `pricing.overrides` use underscores. In `modelPricing`, `longPrompt` was added for Haiku 5.5. You can leave an existing configuration on its old keys or move it to the new ones.